"Naive RAG" is an industry name for the basic retrieval augmented generation pipeline that the Claude Cookbook RAG guide, published July 2, 2024, builds as Level 1. It has three steps. Documents are first chunked by heading, with each chunk containing only the content of one subheading. Each document is then embedded. Finally, cosine similarity is used to retrieve the documents that Claude draws on to answer the query.